**Q: If the review-reputation skill pulls zero tickets from HubSpot, that means my connector is broken and I should see a warning, right?**

No, a count of zero is treated as a normal result. The review-reputation skill in Anthropic's Small Business plugin (GitHub repository anthropics/knowledge-work-plugins) tells Claude to note the count in the Sources section of its report and keep going:

```
HubSpot tickets: 0
```

The reasoning is that test portals and new HubSpot accounts legitimately have 0 tickets, so a message such as "HubSpot returned 0 tickets. Check your connection or permissions." creates noise and erodes trust. Claude is told to flag a connector issue only if authentication itself fails. An empty ticket list with working authentication is simply recorded.